A sensor package signed by Zscaler, Upwind, Tanium, SentinelOne, Pluto Security, Palo Alto Networks, Netzilo, Neo, Kontext, Evoke Security, CrowdStrike, or AIR can be installed in the virtual machine that Claude Cowork runs on a user's computer. Claude Desktop won't install a package that lacks a signature from one of their keys. These twelve companies are the approved endpoint detection and response (EDR) vendors for running a sensor in Cowork, a beta feature of Team and Enterprise plans.